**Capture limits of `read_network` and `read_console`**

`read_network` returns network entries and `read_console` returns console entries when Claude calls them through the browser use tool (`browser_toolset_20260801`). Neither runs on Anthropic's side; both rely on the browser automation that your application operates. Two limits follow. The results contain only what that automation is able to capture, and they start at the moment it attached to the tab, so earlier activity in that tab isn't reported.